**Nobody here can tell me which skills, plugins, and MCP servers our staff use with Claude. How do I get a list?**

Sun Security builds that inventory. It uses the Claude Compliance API, through which security platforms read Claude activity, to discover the agents, MCP servers, skills, and plugins in use across Claude, Claude Code, and Cowork.

The list is only the first step. Sun Security enriches the activity with endpoint, SaaS, cloud, and identity context, and uses the combined picture to surface sensitive-data exposure and risky agent behavior. Session content from Cowork and Claude Code is part of what the Compliance API offers on Claude Enterprise, where the Primary Owner must enable the API before you connect a platform.